**Q: Our router spreads traffic across Claude Haiku 5.5, Claude Sonnet 4.6 and Claude Opus 4.5. Do I need a fallback branch for whichever one lacks structured outputs?**

None of those three needs one. Structured outputs, meaning JSON outputs (`output_config.format`) and strict tool use (`strict: true`), are supported on these Opus, Sonnet and Haiku models in the Claude API:

- **Opus:** Claude Opus 5.6, 5.5, 5 and 4.8, plus the earlier Claude Opus 4.7, 4.6 and 4.5
- **Sonnet:** Claude Sonnet 5.6, 5.5 and 5, plus the earlier Claude Sonnet 4.6
- **Haiku:** Claude Haiku 5.5 and 4.5

If you later add Claude Opus 5.6 or Claude Sonnet 5.6 to the router, check your schemas first: those two return a 400 for keywords that aren't part of JSON Schema.